A marketing tool produces product launch briefs, and each job is described by the result wanted plus criteria for it. The developer's code first opens a conversation with the agent, then sends the goal in a second request, and has to handle the case where the second step fails and leaves an unused session.

Claude Managed Agents can start an outcome-driven session in a single call. The goal is expressed as a `user.define_outcome` event, and session creation accepts that type in `initial_events`, the array of events processed at creation. The developer passes one such event, including its `rubric`, to `client.beta.sessions.create()` in the Python SDK alongside `agent` and `environment_id`.

Two mistakes return 400: leaving out the `rubric`, and including more than one `user.define_outcome`. A valid request creates the session directly in `running`; an invalid event means no session is created.